Changing one sentence in a car-wash chain's membership assistant requires a full release, since the settings are assembled in code each time it runs. That is how the Claude Agent SDK works: `ClaudeAgentOptions(...)` in Python, or `options` in TypeScript, is constructed per run.

With Claude Managed Agents (beta), the configuration moves to the server. A single `client.beta.agents.create(...)` call (`POST /v1/agents` over HTTP, `ant beta:agents create` on the CLI) creates an agent that the server stores and versions. Any later update that changes the agent produces a new version.

Each session can be pinned to a chosen version, shown here in Python:

```python
session = client.beta.sessions.create(
    agent={"type": "agent", "id": agent.id, "version": agent.version},
    environment_id=environment.id,
)
```

Pinning to a newer version promotes the edit, and pinning to an older one rolls it back. Neither move needs a deploy.